A gardening-advice chat service builds its own `messages` array through several layers of middleware. Its developer wants proof, before upgrading to Claude Fable 5.2, that none of those layers changes earlier content.

This matters because on Claude Fable 5.2 each `thinking` block is valid only against the `system` prompt, `tools` and messages before it. Sending a block back after any of those changed fails the prefix check with a 400 error. To find such edits:

1. Run a session against `claude-fable-5-2` with the `thinking-binding-controls-2026-08-01` beta header.
2. Set `prefix_mismatch_behavior: "drop_block"`, which drops affected blocks and continues.
3. Log `input_transformations`.
4. Fix the cause of every `prefix_binding_mismatch` entry.

In production, the default is `"error"`. Use `"drop_block"` there only as a stopgap while fixing edits, because dropping blocks can raise output tokens.